**Update Workspace (Claude API, beta organization API)**

Update Workspace is the method in the Claude API's beta organization API that changes the settings of an existing Workspace. It uses the HTTP method `POST`, and the Workspace to change is named in the path through `workspace_id`, which is a string.

```
POST /v1/organizations/workspaces/{workspace_id}
```

Two headers are accepted, and both are optional: `anthropic-version`, a string, and `anthropic-beta`, an array of beta values.